**Q: I registered an OAuth app for Claude Desktop's built-in GitHub connector, but sign-in fails. Is it because I never generated a client secret?**

No. Don't create a client secret: the OAuth device flow doesn't use one, and Claude Desktop never asks for it. Check **Enable Device Flow**, because sign-in fails without it.

For the local connector on third-party inference, the registration goes like this:

1. In your GitHub organization, open **Settings → Developer settings → OAuth Apps → New OAuth App**.
2. Set an **Application name** and **Homepage URL** that users will recognize.
3. Enter any valid URL as the **Authorization callback URL**. GitHub requires the field, though the device flow uses no redirect.
4. After registering, select **Enable Device Flow** and save.
5. Note the **Client ID** for the entry's `clientId` field.